**My logs are full of Managed Agents IDs and I keep mixing them up. Can I tell a thread ID from a session ID by looking?**

The example response for the Claude API's Archive Session Thread endpoint (beta) shows a type prefix on each ID:

- `sthr_` marks the session thread, as in `sthr_011CZkZVWa6oJjw1rgXZpnBt`.
- `sesn_` marks the session, as in `sesn_011CZkZAtmR3yMPDzynEDxu7`.
- `agent_` marks the agent, as in `agent_011CZkYqphY8vELVzwCUpqiQ`.

They appear in the fields `id`, `session_id` and `agent.id`. In the path `/v1/sessions/{session_id}/threads/{thread_id}/archive`, the `sesn_` value therefore comes first and the `sthr_` value second. An inline agent (`"type": "inline"`) has no `id` at all.